The Message Batches API, as Anthropic announced it on October 8, 2024, let developers send up to 10,000 queries in a single batch. A batch is a group of queries submitted together for asynchronous processing. Anthropic said that each batch would be processed within 24 hours, and added that completion was often much quicker than that.